Getting the forecast for one scheduling group in the Zoom Workforce Management API means putting both a forecast ID and a scheduling group ID in the path. That operation is named `Getforecastofschedulinggroup`:

```
GET /workforce-management/forecasts/{forecastId}/scheduling-groups/{schedulingGroupId}
```

Listing forecasts uses a shorter path with no path parameters, under the operation ID `Listforecasts`:

```
GET /workforce-management/forecasts
```

Together these two calls make up the whole Forecasts tag in the endpoint inventory of the Zoom plugin from Anthropic's `knowledge-work-plugins` repository.